**Explicit breakpoints for multi-turn caching: one moving, one fixed (Claude Python SDK)**

Explicit cache breakpoints in the multi-turn prompt caching pattern of the Claude Messages API come as a pair of `cache_control` markers. The first moves on every turn to the final block of the final message. The second stays on the system message. If the system message goes unused for more than 5 minutes and is evicted from the cache, the fixed marker makes the next request add it back.

```python
client = anthropic.Anthropic()

response = client.messages.create(
    model="claude-opus-5-6",
    max_tokens=1024,
    system=[
        {
            "type": "text",
            "text": "...long system prompt",
            "cache_control": {"type": "ephemeral"},
        }
    ],
    messages=[
        {"role": "user", "content": "What is a comet?"},
        {"role": "assistant", "content": "A comet is an icy body that orbits the Sun."},
        {
            "role": "user",
            "content": [
                {
                    "type": "text",
                    "text": "How does it differ from an asteroid?",
                    "cache_control": {"type": "ephemeral"},
                }
            ],
        },
    ],
)
```